**Synced plugins in Claude Code**

Synced plugins are how plugins enabled in claude.ai's admin settings arrive in Claude Code. An administrator opens the plugins page in **Organization settings** on claude.ai (claude.ai/admin-settings/skills?tab=inventory) and turns plugins on for members' claude.ai accounts, and those plugins then reach Claude Code as synced plugins. This route is distinct from pre-installing plugins through Claude Code managed settings, which relies on the `extraKnownMarketplaces` and `enabledPlugins` keys.